An astronomy club's overnight digest has `claude-sonnet-5-5` gather observing reports from member blogs. One morning the log shows Claude questioning whether an instruction on a page had come from the operator, with nobody awake to answer.

That matches a built-in defense of the browser use tool (`browser_toolset_20260801`). Classifiers automatically scan what the browser returns, such as page text or screenshots, for potential prompt injections (page content written to manipulate Claude). On a hit, they steer the model to check that the instruction really came from you before acting. This layer sits on top of Anthropic's training of the model to resist injections.

It doesn't suit every use case, and jobs without a human in the loop are one example. To opt out, contact support at https://support.claude.com/en/. Your own precautions, such as isolation and a domain allowlist, remain important even with the classifiers on.